**A refused Bash command saying the sandbox is off**

If a sandboxed Bash command in Claude Code is refused with a message that the sandbox is off for the session, the sandbox could not start. Version 2.1.328 made this the way such a failure is reported, on the next sandboxed Bash command, except when the setting `sandbox.failIfUnavailable` is set. A command can also end up running unsandboxed through a hook. From the same release, when a shell command is rewritten into one that is excluded from the sandbox, it runs outside it, and the hook type concerned is PermissionRequest.